Resuming an interrupted stream is a recovery method for streaming Messages API requests to Claude 4.5 models and earlier. It applies after network issues, timeouts or other errors, and it picks the response up at the point where it stopped, which saves re-processing the entire response. Tool use and thinking blocks cannot be partially recovered, so streaming resumes from the most recent text block. A stream that uses structured outputs or strict tools is an exception: its partial output is discarded and the request is sent again. Claude 4.6 and later models build the continuation request differently.